Yuki inherits a project whose Claude Code settings contain rules like `Bash(ls:*)`. Taking the colon for a general-purpose wildcard marker, she imitates it with `Bash(git:* push)`, and the new rule never matches anything she tries.

The `:*` suffix is an equivalent way to write a trailing wildcard in a Claude Code Bash rule, so `Bash(ls:*)` matches the same commands as `Bash(ls *)`: `ls -la` and `ls`, though not `lsof`. The inherited rules can stay as they are.

That form is recognized only at the end of a pattern. In `Bash(git:* push)` the colon is treated as a literal character, so the rule won't match git commands. Yuki names the subcommand first and puts the wildcard last, writing `Bash(git push *)` to match commands that begin with `git push`.